**Code review: an MCP Connector request with half its configuration (Go SDK)**

A pull request adds the Claude API's MCP Connector, a beta feature for using the tools of an MCP server, to a support service written in Go. The author wants Claude to have only the server's `search_tickets` tool. The submitted request on `client.Beta.Messages.New` configures the server this way and has no `Tools` field:

```go
MCPServers: []anthropic.BetaRequestMCPServerURLDefinitionParam{
    {URL: "https://mcp.example.com/mcp", Name: "my-server"},
},
```

**Comment 1: the declaration itself is right.** A server entry takes a URL and a name, and this one has both.

**Comment 2: the second half is missing.** `MCPServers` alone is not enough. The request also needs a `BetaMCPToolsetParam` in `Tools`, and its `MCPServerName` must be the same server name, here `"my-server"`.

**Comment 3: use allowlist mode for the single tool.** Setting `Enabled` to false in `DefaultConfig` switches the server's tools off by default. `Configs`, a map keyed by tool name, then turns on the ones you want. This block resolves comments 2 and 3 together:

```go
Tools: []anthropic.BetaToolUnionParam{
    {OfMCPToolset: &anthropic.BetaMCPToolsetParam{
        MCPServerName: "my-server",
        DefaultConfig: anthropic.BetaMCPToolDefaultConfigParam{Enabled: anthropic.Bool(false)},
        Configs:       map[string]anthropic.BetaMCPToolConfigParam{"search_tickets": {Enabled: anthropic.Bool(true)}},
    }},
},
```

**Comment 4: keep the types in the beta family.** The slice is `[]anthropic.BetaToolUnionParam`, with the toolset under `OfMCPToolset`. User messages should be built as `anthropic.NewBetaUserMessage(anthropic.NewBetaTextBlock(...))`.